To register a plugin marketplace (a catalog of plugins) from your own disk in Claude Code, you can point the add command at a folder or at a file. The folder must have `.claude-plugin/marketplace.json` inside it, while the file must be a `.json` file. Paths to files of any other kind are rejected, and the rejection reads `File path must point to a .json file (marketplace.json)`.